**I'd like Claude to open links from search results but not hop onward to links it finds in pages it already fetched. Possible?**

Yes. Use the `url_sources` parameter of the Claude API's web fetch tool, which controls where fetchable URLs may come from. Its `server_tool_results` key accepts `"all"`, `"none"`, or an `"only"` or `"except"` filter, and those filters name `web_search` or `web_fetch`:

```json
{
  "tools": [
    { "type": "web_search_20250305", "name": "web_search", "max_uses": 3 },
    {
      "type": "web_fetch_20260318",
      "name": "web_fetch",
      "url_sources": {
        "server_tool_results": {
          "type": "only",
          "tools": [{ "type": "tool_reference", "name": "web_search" }]
        }
      }
    }
  ]
}
```

The `client_tool_results` key takes the same four types, with filters that name client tools. The `user_input` key, for URLs in user messages, is simpler and takes only `"all"` or `"none"`. Keys you leave out keep the default `{"type": "all"}`.